Tomás is wiring Claude on Amazon Bedrock to a virtual desktop. He sent a very short tool definition, and he wonders which fields his handler should expect when Claude asks to click somewhere or type something, since he never defined any.

He is using computer use, where Claude makes tool requests to control a computer interface and the schema that he sends is expanded automatically. The Claude Academy course "Claude with Amazon Bedrock" covers this in a lesson written for the `computer_20250124` version of the tool. In that version, the minimal computer tool schema includes the display size. It expands behind the scenes into a long schema with these properties:

- `action`
- `coordinate`
- `duration`
- `text`

Tomás supplies the small schema with his display size, and his server executes each tool use request that Claude sends back.